The Spend Limits API and the Usage and Cost Analytics API follow the same rules for money and for lists, which helps when a Claude Enterprise job uses both. Every monetary value is a decimal string in minor units, such as cents, so `"75000"` in USD is $750. List results paginate with an opaque cursor. A job meant to cover the whole organization sets `limit` explicitly, as in `limit=100` for spend limits or `limit=1000` for cost rows, and goes through every page.